**Q: On that quick Firecrawl layout fix, I take it Claude confirmed the result on the live site before Eric Ciarla merged?**

It didn't, and it said so. In the September 15 fix, Firecrawl cofounder Eric Ciarla had tagged Claude through Claude Tag, Anthropic's agent for team channels, about divider lines spilling into the navigation. The live page sat behind a login, so Claude reported that it had checked the layout on an isolated copy.

Anthropic's case study notes that this report let Ciarla know what was still unverified. He had that information before he reviewed and merged the pull request, which had 127 unit tests passing.